**Which API knows who's in which group in Claude Enterprise?**

*My manager wants a report of our teams, their people and their roles in Claude Enterprise. Some of our groups come in through SCIM. I don't know which API to look at.*

Look at the directory endpoints of the Compliance API. For a Claude Enterprise organization, they expose the linked organizations, the users in each one, the roles defined on each, and the groups with their members. Groups are covered whether they are role-based access control (RBAC) groups or were provisioned through SCIM (System for Cross-domain Identity Management).

A reporting dashboard like yours is one intended use. The same endpoints also seed eDiscovery user lists and let you reconcile group membership against an external system of record. Authenticate with a Compliance Access Key.